The general counsel of a shipping company has a list of six people to question under oath and cannot tell which part of each session deserves the most attention. Step 1 of the deposition-prep workflow, a skill in Anthropic's claude-for-legal litigation-legal plugin, starts with the question "Who is this witness?" Claude is to establish the witness's name, role and relationship to the case, then why the witness is being deposed and what the legal team needs from them. That reason connects to the case theory. If the witness can establish the pivot fact, meaning the fact the case turns on, that becomes the centerpiece of the outline. For each of the six people, counsel therefore settles the purpose of the deposition before any topics or questions are drafted.